After every planning meeting, Kofi, a project coordinator, spends an hour rereading his notes, pulling out the to-dos, and typing each one into the team's issue tracker by hand.

Claude Code can be given both steps in one request. The Claude Code prompt library's example for turning a meeting into tickets is:

```text
read @meeting-notes.md and write up the action items, then create a ticket in our issue tracker for each one, with acceptance criteria
```

The `@meeting-notes.md` part points Claude at the notes, and Kofi replaces it with the name of his own file. The prompt asks for acceptance criteria on each ticket, meaning the conditions for calling the work done.

There is a prerequisite. This prompt needs the issue tracker added as a claude.ai connector or as an MCP server, so Kofi sets up one of those two connections before he sends it.